**Q: My cost spreadsheet hardcodes prompt cache reads at 10% of input for all Claude models. That's still right, isn't it?**

That formula overstates the cost on several models, because the cache read rate depends on which Claude model you call. As a share of each model's base input price, a read costs:

- **2.5%** on Claude Fable 5.2, Claude Mythos 5.2, Claude Fable 5.1 and Claude Mythos 5.1
- **5%** on Claude Opus 5.6, Claude Opus 5.5, Claude Sonnet 5.6 and Claude Sonnet 5.5
- **10%** on other models, Claude Mythos 5 among them

Replace the constant with a per-model lookup. On Claude Mythos 5, 10% of the $10 base input price gives $1 per million tokens read from the cache.